**Could someone show me a working curl command for wiping an RBAC group's Claude Code managed settings? I'm unsure which headers I can skip.**

This command calls the beta Claude Code Managed Settings API, which only Claude Enterprise organizations can use:

```bash
curl https://api.anthropic.com/v1/organizations/claude_code/managed_settings/rbac_groups/$RBAC_GROUP_ID \
    -X DELETE \
    -H 'anthropic-version: 2026-10-21' \
    -H 'anthropic-beta: ce-claude-code-managed-settings-2026-10-06' \
    -H "Authorization: Bearer $ANTHROPIC_API_KEY"
```

You may omit `anthropic-version`, which is optional. The `anthropic-beta` header is required, and dropping it gets you a `404`. Set `RBAC_GROUP_ID` to the group's ID, which begins with `rbac_group_`, and set `ANTHROPIC_API_KEY` to an organization-level Admin API key with the `write:claude_code_managed_settings` scope.